With two reps (repeat runs) of each case, the starting run of an eval hill-climbing loop on a Claude-powered app leaves two JSON objects per case in `results.jsonl` and two transcript files per case, named by the pattern `traces/<id>_rep<k>.json`. Test cases get transcripts too, but the analyzer, which reads transcripts to suggest the next edit, receives the train split's only. A per-variant header goes in `summary.json`. The folder that holds all three is `baseline/`.